"No silent supplement" is a rule in the `/ip-clause-review` skill of Anthropic's claude-for-legal repository. If the configured legal research tool returns few or no results for a rule the memo needs, Claude is to report what was found and stop, not fill the gap from web search or model knowledge without asking. It then offers four options: broaden the search query, try a different research tool, search the web with results tagged `[web search — verify]`, or flag as unverified and stop. A lawyer decides whether to accept lower-confidence sources.